"Deny always wins, like a firewall," says a new hire at a bike-share company, reviewing Claude's network rules for Slack. That is half right.

Claude Tag (API in beta, Claude Enterprise organizations only) attaches Bundles of domain entries and credentials at levels such as channel and workspace. In an environment that Anthropic hosts, Agent Proxy stops at the first level with a match, starting with the channel. Within that level, a block entry refuses the request even when an allow entry or Bundle credential also matches. If only an allow entry or credential matches, the request goes through.

Across levels, the narrower one normally decides. Say the workspace's Bundle blocks `api.example.com` while a Bundle attached to the dispatch channel allows it. Claude in that channel still reaches the host, because the workspace's block is never consulted for that request.